**Cleanup and CLAUDE.md findings on Opus 5.5 and Sonnet 5.5**

Reviews run on Opus 5.5, Sonnet 5.5 and other models without tuned review settings picked up two more kinds of finding on October 5, 2026: cleanup, and CLAUDE.md conventions. The extra reporting arrived with Claude Code version 2.1.290, and it was tied to one effort level, medium, of the `/code-review` command.